The settings screen of a true-crime newsletter editor has a dropdown labelled "backup model", and someone has to decide what goes in it. The editor is a C# app whose drafts come from `claude-sonnet-5-6` on the Claude API.

Only two entries belong there. The dropdown would feed the array form of server-side refusal fallbacks, which names the model that takes over a declined request. For a `claude-sonnet-5-6` request, that array may name only `claude-sonnet-5-5` and `claude-sonnet-5`. With the Anthropic C# SDK, a valid choice on the `client.Beta.Messages` call looks like this:

```csharp
Fallbacks = new([new("claude-sonnet-5-5")]),
Betas = ["server-side-fallback-2026-07-01"],
```

A model such as `claude-opus-4-8` falls outside that pair and should not be offered. The feature is in beta and is documented only for the Claude API and Claude Models on Google Cloud (Anthropic managed).